Stopping a Claude Managed Agents agent from TypeScript, for instance in a handler for a cancel button, takes a single request. The event needs nothing beyond its `type` field in this call. It travels through the same beta method used for other session events, with the type set to `user.interrupt`:

```ts
async function cancel(sessionId) {
  await client.beta.sessions.events.send(sessionId, { events: [{ type: 'user.interrupt' }] });
}
```